`404` on a resent `DELETE` has a specific meaning in the Claude Tag API, a beta for Claude Enterprise organizations only. When the first attempt returned `503` and the resend returns `404`, the resource is already gone. Credentials of a Claude Tag Bundle need one check before you conclude that. Their IDs change when a person replaces the secret in claude.ai, so list the Bundle's credentials and see whether one has the same name and hosts as the credential you meant to delete.